A wedding seating planner streams responses from the Claude Messages API and hands Claude's table assignments to a layout tool. The developer grabs the arguments from the first event that announces the call, and every chart renders with zero guests seated.

That first event, `content_block_start`, never holds the arguments. For a `tool_use` block it contains only `input: {}`, an empty placeholder. The real assignments follow in a series of `input_json_delta` events, each carrying one piece of text in its `partial_json` field.

The fix is to ignore the placeholder, join the `partial_json` strings in order, and parse the joined text once the block closes at `content_block_stop`. This holds for standard tool streaming and for fine-grained tool streaming (`eager_input_streaming` set to `true`). In the fine-grained case the fragments are not validated by the server, so the parse needs error handling.